Saying "hi" to `claude-opus-5-6` over raw HTTP, with a `max_tokens` of 256 and no token pasted by hand, takes one shell command after `ant auth login`:

```bash
curl https://api.anthropic.com/v1/messages \
  -H "Authorization: Bearer $(ant auth print-credentials --access-token)" \
  -H "anthropic-version: 2026-10-21" \
  -H "content-type: application/json" \
  -d '{
    "model": "claude-opus-5-6",
    "max_tokens": 256,
    "messages": [{"role": "user", "content": "hi"}]
  }'
```

The shell fills in the bearer token for this Claude Messages API call by running the `ant` CLI command inside `$(...)` and placing its output after `Bearer`. That technique is command substitution. It reuses a CLI login, whereas CI jobs use Workload Identity Federation.